A caseworker finishes signing in at her agency's identity provider and immediately sees "Login timeout. Please sign in again." from Claude for Government. She had taken only seconds, so the word "timeout" makes no sense to her or to the service desk.

Two SAML problems can produce this page right after a person signs in at the provider. The SAML response, the message that the provider sends back about the sign-in, may arrive outside its validity period. It may also name the wrong audience, the value that identifies the application the response is meant for.

The administrator should address both. First, check the clock on each identity provider server that the agency runs. Second, set the audience in the provider to the tenant's **SP Entity ID / Audience** value from Claude for Government.